Control is one argument for client-side fallback, the beta Claude SDK middleware that retries refused Messages API requests. The developer writes the list of fallback models, so the choice of who answers after a refusal is theirs. With a state object created per conversation and passed on every request, a conversation also remains on the model that answered. Server-side fallback is still preferred where available, since it needs one request rather than two.